**Project Rainier: what is it?**

Project Rainier is a computing cluster that Anthropic said, on December 3, 2024, it was collaborating with AWS to build. Anthropic described it as "an EC2 UltraCluster of Trn2 UltraServers containing hundreds of thousands of Trainium2 chips." Trainium2 is the AWS chip that Anthropic called AWS's most advanced AI chip. The project was presented as work in progress on that date, in the same announcement in which Anthropic said it had begun optimizing Claude models to run on Trainium2.